**Which math visuals reach the student page**

A blank organizer, a number line to mark, or the data set the problems analyze can be printed for students, because students work with them. A worked reference table cannot; it remains with the teacher. In either case the lesson plan shows the visual beside its rationale, drawn from a dedicated `shared` key holding a `fill_table`, `number_line` or `data_table` block. The `k12-lesson-plan-creation` skill in Anthropic's k12-teacher-skills repository calls this item the visual scaffold.